Volunteers who maintain a client library are planning their next release. They know that one type change will break their users' builds, and they dread an issue tracker full of identical compile errors.

Model Context Protocol (MCP) proposal SEP-2106 (Final, created 2026-01-06) spells out what SDKs do here. Generated types should mirror the new schema: `unknown` for `structuredContent` (a tool's machine-readable result) and open-ended `inputSchema` and `outputSchema`. In TypeScript, the move from `{ [key: string]: unknown }` to `unknown` is source-breaking, although the wire format stays the same.

The proposal gives maintainers two SHOULD-level tasks. One is to document the migration in the SDK's release notes. The other, where ergonomic, is to provide typed helpers, for example generics over a tool's `outputSchema`, so that consumers need not hand-write narrowing guards (runtime checks that a value is an object) at every call.